**The tool use workflow in the Claude API**

Tool use in the Claude API is a workflow in which Claude asks for a function to be called and your application does the calling. When Claude's response contains a tool use block, which is its request for a tool call, your code executes the function and sends the results back to Claude. Claude then replies with a final message that works those results into a natural response for the user. That exchange completes the workflow, because Claude now has the information it asked for.